`mcp_servers` is an array in a bootstrap response, the per-user JSON that an admin's endpoint returns, listing the MCP servers the Claude for Office add-in connects to for that user. Each entry has `url` (the server endpoint, interpolated), `label` (the display name in the add-in UI) and optional `headers`, sent on every request to that server. Interpolated means that `{{key}}` templates are replaced from the merged config, and header values get this treatment too.

```json
"mcp_servers": [
  { "url": "https://mcp.linear.app/sse", "label": "Linear" },
  {
    "url": "https://internal.yourcompany.com/mcp/risk",
    "label": "Risk Dashboard",
    "headers": { "Authorization": "Bearer {{gateway_token}}" }
  }
]
```